Owen opens a terminal on a new machine, launches Claude Code, and is back at his prompt within a second. The only clue is `sandbox required but unavailable`.

Claude Code exited on purpose. His session requires Bash sandboxing, the feature that restricts file writes and network access for Claude's shell commands, and the sandbox couldn't start. One example of a session that requires it is a session with the `sandbox.failIfUnavailable` setting on. The error message states the reason, and fixing that reason is the remedy. A missing `bubblewrap` or `socat` package is one such reason, and Owen would install whichever is absent. The platform matters too: if he is on native Windows or on WSL1, he needs to run Claude Code in WSL2 instead.